# Worked Example: Drafting a Project Plan with Confluence, Box and Notion in Claude

This example follows a project lead using three of Claude's interactive connectors, which since Anthropic's November 10, 2026 update can open a supported tool beside the conversation. It assumes the new features have reached her account and that she has connected all three tools.

**Confluence.** Using the Atlassian connector, she opens the team's planning page beside her Claude chat. What she gets is the full Confluence editor, signed into her own account, and not a limited preview. She asks Claude to write an overview and edit the existing milestones, then reviews its changes live on the page. To read the page with more room, she hides the chat; going full screen is her other option.

**Box.** The project brief lives in Box. She opens the file next to the chat and asks Claude to revise it to match the new overview. Before keeping the changes, she compares the two versions side by side.

**Notion.** She then asks Claude to create a Notion database for the milestones; a Notion doc would also have been possible. She builds part of it by chatting with Claude and edits the rest herself, without leaving Claude. As with Confluence, Notion opens as the full editor under her own account.